Volunteers wrote 650 test questions for a museum's history guide, which uses the Claude API with a collection lookup. Some dates are disputed, some answers seem mistaken, and some facts are common knowledge. The developer needs these problems sorted by kind.

A per-case auditor, one isolated model call per eval case, checks the case itself with these flags in its prompt:

```
- ambiguous: could two careful experts reasonably disagree on the correct answer?
- gold_suspect: does the reference answer look wrong, incomplete, or arguable?
- answerable_from_memory: could a well-read model answer this without doing the intended work?
- other: anything else that would make this case's result misleading.
```

A question that historians would answer differently gets `ambiguous`. A doubtful expected answer gets `gold_suspect`, "gold" being the reference. A famous fact needing no lookup gets `answerable_from_memory`, and `other` is the catch-all for misleading results that fit no named flag.